**I'm updating our architecture diagram for a move from Amazon Bedrock to Claude Platform on AWS. Does "data processor: AWS" stay as it is?**

That label has to change. On Amazon Bedrock, AWS is the data processor, and Anthropic does not retain inference inputs or outputs. On Claude Platform on AWS, Anthropic processes inference data as an independent data processor, while AWS handles billing and identity metadata under the marketplace model.

Retention differs along with the processor. Anthropic's Zero Data Retention (ZDR) program doesn't apply on Bedrock, and on Claude Platform on AWS it is available on request through your Anthropic account representative. The data retention requirement for Covered Models applies on both platforms.